A trip has an origin and a destination of identical shape, so the shape can be written once in a Claude structured outputs schema:

```json
{
  "type": "object",
  "properties": {
    "origin": { "$ref": "#/$defs/airport" },
    "destination": { "$ref": "#/$defs/airport" }
  },
  "required": ["origin", "destination"],
  "additionalProperties": false,
  "$defs": { "airport": { "type": "string" } }
}
```

JSON outputs and strict tools accept this, and `definitions` is supported too. Making the definitions recursive returns a 400 error, as does pointing outside the schema with something like `'$ref': 'http://...'`. The linking keyword is `$ref`. Claude 5.5 and earlier models have some differing rules and limits.